# Questions about locating and labeling Claude Code sessions

**I renamed a Remote Control session in the Claude app. Will the CLI show the new name?**

It will on Claude Code v2.1.221 or later. A Remote Control session renamed from claude.ai or the Claude app takes the same name in the CLI. The desktop app offers its own way to rename a session as well.

**Why is one of my running sessions listed as `mac-quiet-otter`?**

With Remote Control on in Claude Code v2.1.349 or later, a session that has no title is listed under the name displayed by claude.ai and the Claude app, and `mac-quiet-otter` is an example of such a name.

**How do I search my saved sessions?**

Open the session picker, the interactive list of saved conversations, with `/resume` or `claude --resume`. Type `/` or simply begin typing, because any printable character except `Space`, `j`, and `k` enters search mode and filters the list.

**All I have is a link to a merge request. Is that enough?**

Paste the URL into the picker's search and it finds the session that created the request. Pull or merge request URLs from GitHub, GitHub Enterprise, GitLab, and Bitbucket are accepted.

**Can I hide finished sessions from the picker?**

Look at the picker's keyboard hints first. If `ctrl+e` appears there, highlighting a session and pressing `Ctrl+E` archives it, and the same shortcut unarchives it. If `ctrl+s` appears, `Ctrl+S` switches archived sessions between shown and hidden. An archived session's transcript remains subject to deletion under Claude Code's retention sweep rules.